The pptx skill in Anthropic's anthropics/skills repository tells Claude to rerun all four image-conversion commands after fixing a deck:

```bash
python scripts/office/soffice.py --headless --convert-to pdf output.pptx
rm -f slide-*.jpg
pdftoppm -jpeg -r 150 output.pdf slide
ls -1 "$PWD"/slide-*.jpg
```

Its stated reason is that "the PDF must be regenerated from the edited `.pptx` before `pdftoppm` can reflect your changes."